# Code review: annotations and binary contents in an MCP server

A teammate submitted this resource entry for a Model Context Protocol (MCP) server targeting specification version 2026-07-28. All three annotation values are wrong:

```json
{
  "uri": "file:///project/README.md",
  "name": "README.md",
  "annotations": {
    "audience": "user",
    "priority": 8,
    "lastModified": "last Sunday"
  }
}
```

Annotations are optional hints that tell clients how to use or display a resource. Placing them in an `annotations` object is correct.

**`audience`.** This annotation is an array, so a bare string does not fit. Its valid values are `"user"` and `"assistant"`. Write `["user"]` here, or `["user", "assistant"]` if the content is useful for both.

**`priority`.** The scale runs from 0.0 to 1.0, which puts 8 out of range. A 1 marks the resource as most important, effectively required, and a 0 marks it as least important, entirely optional.

**`lastModified`.** The value has to be an ISO 8601 timestamp of the resource's last modification.

Corrected, with an optional title and MIME type added:

```json
{
  "uri": "file:///project/README.md",
  "name": "README.md",
  "title": "Project Documentation",
  "mimeType": "text/markdown",
  "annotations": {
    "audience": ["user"],
    "priority": 0.8,
    "lastModified": "2025-01-12T15:00:58Z"
  }
}
```

**Contents.** The teammate also asked how to return a PNG image. MCP contents come in two forms. The `text` field is for text, as in `{"uri": "file:///example.txt", "mimeType": "text/plain", "text": "Resource content"}`. Binary data goes base64-encoded into `blob`:

```json
{ "uri": "file:///example.png", "mimeType": "image/png", "blob": "base64-encoded-data" }
```